An agent loop that rebuilds its `tools` array on every turn should emit the same advisor caching setting each time. With the advisor tool, in beta on the Claude API, flipping that setting mid-conversation produces misses in the advisor model's cache. The change also counts as editing `tools`, which can lead to a 400 error on the request that follows. The field in question is `caching` on the `advisor_20260301` definition, for example `{"type": "ephemeral", "ttl": "5m"}`, and it is meant to be set once per conversation.